Wholesale orders at a coffee roastery move to a new price sheet at 9 a.m. The developer intends to update the guidance on Claude's ordering tools at 8:59, while account managers are mid-conversation with Claude in two Slack channels.

The timing will not work for those open conversations. The guidance is the instruction text of a Claude Tag Bundle, a named set of access attached to Slack channels or workspaces. When that text changes through the Claude Tag API, sessions already in progress do not receive it. Only sessions that start after the update get the new wording, and this holds in every place where the Bundle is attached, since all of them share one text. Work that depends on the new guidance needs a session begun after the update. The API is in beta and available only to Claude Enterprise organizations.